# Timeline: how Claude Tag took hold at Carvana

Carvana, an online car retailer, wanted AI inside Slack, where whole teams could watch it work and join in. Anthropic's case study on the company records the following stages.

1. **First homegrown bot.** Carvana built its own agent loop, an API call wired to a few tools.
2. **Second homegrown bot.** About a year before the case study, it wrapped the Claude Agent SDK in a Slack app. The wholesale platform team declined to use the homegrown tools, since it was unsure how long they would be supported or whether another migration would follow.
3. **Claude Tag launches.** Carvana adopted Claude Tag, a Slack-based AI agent for which Anthropic handles hosting, authentication and infrastructure.
4. **Migration.** A member of the Pathfinders, Carvana's internal testing group, told Claude Tag to watch all of the outgoing chatbot's answers and pick up whatever it needed in order to replace that bot. That was the only instruction. After Claude Tag spent a week or two on the old bot's output, the team switched over.
5. **Organic spread.** Teams posted their successful investigations in open Slack channels. Colleagues could see how Claude Tag worked and spot further uses for it.
6. **The holdout joins.** The wholesale platform team went all in. "Once the team saw that Claude Tag had the capabilities and controls it needed, they were able to adopt with confidence," said Alex Devkar, SVP of Engineering and Analytics.
7. **Beyond triage.** When the case study was written, half a dozen Carvana teams were building multiplayer flows on top of Claude Tag, meaning workflows that several people share with the AI.

The order of stages 4 to 6 is approximate, because the case study gives them no dates.